# Architect's briefing: models, platforms and data handling for structured outputs

Structured outputs let an application hand Claude a JSON Schema and receive JSON that follows it. Three questions usually come up before adoption.

**Which models can we call?**

| Family | Supported model IDs |
|---|---|
| Fable | claude-fable-5-2, claude-fable-5-1, claude-fable-5 |
| Mythos | claude-mythos-5-2, claude-mythos-5-1, claude-mythos-5, claude-mythos-preview |
| Opus | claude-opus-5-6, claude-opus-5-5, claude-opus-5, claude-opus-4-8, claude-opus-4-7, claude-opus-4-6, claude-opus-4-5-20251101 |
| Sonnet | claude-sonnet-5-6, claude-sonnet-5-5, claude-sonnet-5, claude-sonnet-4-6 |
| Haiku | claude-haiku-5-5, claude-haiku-4-5-20251001 |

Six of these IDs belong to the Claude 4 series: four Opus models, one Sonnet model and one Haiku model. Support doesn't mean identical behavior, because Claude 5.5 and earlier models have some rules and limits of their own.

**Where is the feature offered?** Its status is stable on seven platforms: the Claude API, Amazon Bedrock, Amazon Bedrock (bedrock-runtime), Claude Platform on AWS, Claude Models on Google Cloud (Anthropic managed), Claude Models on Google Cloud (Google managed) and Microsoft Foundry.

**What is kept under zero data retention (ZDR)?** Eligibility is qualified, not unconditional, and restrictions apply to Covered Models. Your prompts aren't stored, and neither are Claude's outputs. The JSON schema alone is cached, for up to 24 hours since it was last used. Tools marked `strict: true`, a feature called strict tool use, get the same treatment because they run through the same grammar pipeline.